**When Claude's tool calls come out wrong**

A developer whose Messages API agent calls a tool at the wrong moment, or skips a tool it should have used, has a correctness problem. The work begins with what each tool says about itself: its description needs to cover the situations that call for the tool and the situations that don't. Next, the developer checks the agent's tool calls by testing them with an eval (an evaluation). The remaining step is to switch on the feature named strict tool use.